The `match` block of a Kubernetes federation rule in Claude API Workload Identity Federation (WIF) tests two things: the service account's `sub` claim, through `subject_prefix`, and the audience set on the projected token. The complete rule also names the issuer, target service account, workspace, scope and token lifetime:

```json
{
  "name": "onprem-inference",
  "issuer_id": "fdis_...",
  "match": {
    "subject_prefix": "system:serviceaccount:inference:inference-worker",
    "audience": "https://api.anthropic.com"
  },
  "target": {
    "type": "service_account",
    "service_account_id": "svac_..."
  },
  "workspace_id": "wrkspc_...",
  "oauth_scope": "workspace:developer",
  "token_lifetime_seconds": 3600
}
```